**A colleague told me to just ask for all the admin scopes on our Zoom app up front so nothing breaks later. My instinct is that we should ask for less. Am I right?**

You are, going by the OAuth scopes-architecture guide in the partner-built Zoom plugin from Anthropic's knowledge-work-plugins repository. It recommends requesting only the minimum scopes, or API permissions, that an app needs, and avoiding broad admin access when it is not needed:

```javascript
// ❌ AVOID: Requesting broad admin access when not needed
scope: "meeting:write:admin user:write:admin recording:write:admin"

// ✅ PREFER: Request only what you need
scope: "meeting:read user:read"
```

In Zoom's classic scope format, the `:admin` level gives account-wide access and requires an admin role to authorize. A scope with no level, such as `meeting:read`, covers only the user's own data, and any user can authorize it.